**A failed save on the Data retention page**

A save can fail in the Claude Console when an organization on Claude Models on Google Cloud (Anthropic managed) turns on Enterprise Frontier Safeguards, a beta feature, and picks a bucket only for Sealed Safety Data. On that platform, Transcripts and Safety Cases need a bucket selected too. When the Data retention page offers no control for this, hold off on saving and reach the Anthropic account team first. The control to look for is named **Safety Case and Transcript storage**.